A reference assistant built on Claude Sonnet 5 serves both parents and working nurses. Its developer wants cautious answers about children's medicine for parents, but worries that a nurse asking for her job will be sent off to a pharmacist.

Anthropic's medication dosing block, a `<medical_guidance>` section copied into the system prompt, sets this boundary itself. The shared block for models such as Claude Sonnet 5 and Claude Opus 5.5 opens with:

```text
This applies only when the person explicitly says the medicine is for a child, and isn't a healthcare professional asking for work.
```

The Claude Sonnet 5.6 and Claude Haiku 5.5 blocks open with the same sentence, and the Claude Sonnet 4.6 block states the same limit in other words. In these blocks, the child-dosing rules cover a parent who says the medicine is for a child, and they exclude the nurse's work question.